**Q: What counts as "inactive" for Claude Tag session retention? People on my team reopen old Slack threads to read them all the time.**

Reading doesn't keep a session alive, because viewing a session in Slack doesn't count as activity. For the **Retention period for Claude Tag sessions** setting on the Enterprise plan, activity means a message, reaction, edit, or button click that reaches Claude, or work Claude does in the session. A session with none of these for longer than your period can be deleted.

One case is easy to miss. When Claude starts a separate session for part of a task, that session counts only its own activity. It can therefore be deleted while the thread it came from is still in use.